Noor manages an infrastructure team and distrusts the chart showing code changes going up. A one-word spelling correction counts the same as a new feature, and much of her team's work never appears as a code change at all.

Anthropic raises the same objection when measuring Claude Code's impact: a typo fix and a feature release are both one pull request (PR). Its advice is to count merged PRs of a defined class, where Claude opens the PR and a person decides whether it ships. Labels such as hotfix or feature release, the ticket ID, and whether Claude was involved make those PRs easy to find in existing systems. For work that is not a PR, such as a service cutover or an incident closed at its root cause, the same rule applies: "count one finished thing, where it lands."